A home-brewing forum's answer bot needs to point to the posts that it draws on, take new instructions when a moderator locks a thread mid-chat, and measure prompts before sending them.

The Claude Messages API has a feature for each need. Search results (the `search_results` source) and citations cover the posts. Mid-conversation system messages, sent with `role: "system"`, carry the new instructions; they are a request-shape capability that flows through the standard inference path, with nothing stored server-side after the response. Token counting at `/v1/messages/count_tokens` counts tokens before a request is sent.

All four are eligible for both zero data retention (Legacy ZDR and the beta EFS ZDR) and HIPAA readiness. So is data residency, set with `inference_geo` on `/v1/messages`.